**Region and notification settings for an EFS bucket and key**

The Region setting and the notification setting apply to whoever holds the S3 bucket and KMS key for Enterprise Frontier Safeguards (EFS) on Amazon Bedrock, whether that is the platform or its end customer. The bucket and key go in the Region where the end customer's Bedrock project will be created. S3 event notifications are set up for `review-cases/` and `review-notices/`, so that no Safety Case goes unnoticed by the holder, who is also the party that reviews Safety Cases.